A freelance editor at a podcast network cannot link her Slack profile to her Claude account, while staff producers linked theirs without trouble. The developer investigating searches the settings response for "tag" and finds nothing relevant.

The Compliance API reports Claude Tag settings under `claude_in_slack_*` names in `GET /v1/compliance/organizations/{organization_id}/settings`:

- `claude_in_slack_enabled` ("Claude Tag"): members can use Claude Tag.
- `claude_in_slack_direct_messages_enabled` ("Allow direct messages", for Claude Tag): members can send direct messages to Claude Tag.
- `claude_in_slack_verified_domain_required` ("Restrict to your verified domains", for Claude Tag): a member's Slack email address must be on a verified domain before they can connect Slack to their Claude account in this organization.

If the third value is true and the editor's Slack email address is not on a verified domain, that accounts for her failed connection.